**What's the long hex string in `ip_ranges_version`, and can I skip it when I save a new Claude IP allowlist?**

You can't skip it. The value identifies one particular stored list, and every write to `POST /v1/organizations/ip_allowlist` in the beta Admin API (header `anthropic-beta: admin-ip-allowlist-2026-10-22`) requires it alongside `ip_ranges`. Take it from your read of `GET /v1/organizations/ip_allowlist`.

The API compares your value with the stored list. When it no longer matches and your request would change the list, you get a 409 and nothing is saved. Recover by reading the list again, applying your change to the ranges that come back, and sending the result with the version from that new read.